**Could someone show me a curl command for archiving a federation rule? I'm unsure what belongs in the body and which credential to use.**

The body is empty; the Claude API call is a bare POST with the rule's ID in the URL:

```bash
curl https://api.anthropic.com/v1/organizations/federation_rules/$FEDERATION_RULE_ID/archive \
    -X POST \
    -H 'Content-Length: 0' \
    -H 'anthropic-version: 2026-10-21' \
    -H "Authorization: Bearer $ANTHROPIC_API_KEY"
```

Despite the variable name `$ANTHROPIC_API_KEY`, the bearer value must be an OAuth access token with the `org:admin` scope, from `ant auth login --scope org:admin` or a workload identity federation rule. Admin API keys are not accepted. The `anthropic-version` header is optional, and `$FEDERATION_RULE_ID` holds the ID of the rule to archive.